**Where do I switch the language Claude listens for when I dictate?**

I chose English when I first set up dictation in the Claude mobile app, and now I want to speak my prompts in French. I can't find where that choice lives.

**Answer:** The setting is called "Speech Input Language." In Claude for iOS or Claude for Android:

1. Tap your initials in the upper right corner.
2. Select "Speech Input Language."
3. Choose your preferred language from the dropdown.

French is one of the 12 languages that dictation, the speech-to-text way of entering prompts, currently supports. Keep in mind that support for languages other than English is in beta, and that includes French.